**Q: I have two copies of ssh installed. Which one does Claude Desktop pick?**

A: Claude Desktop runs the first `ssh` that it finds on the user's `PATH`, so the order of the directories in `PATH` decides between your two copies. That rule holds unless an administrator pins an OpenSSH installation with the `sshClientPath` setting, which names one specific `ssh` program for SSH remote sessions. On macOS and Linux there is an addition: while nothing is pinned, Claude Desktop can also run the system program at `/usr/bin/ssh` in certain cases, even when a different `ssh` comes first on the `PATH`.